Catching a common vulnerability while Claude is still writing the code, and fixing it before the Claude Code session ends, is the job of the security guidance plugin. Among Claude's security tools, this is the one that works at the "in session" stage. A developer who instead needs a deep scan of a whole repository or of a set of changes would use the Claude Security plugin, a different tool at a different stage.